The moment a pull request opens marks the line between two Anthropic tools. Helping a developer write the code is the job of Claude Code. What happens once the pull request is open on GitHub, in repos where the product has been switched on, belongs to Claude Ship. A team that does not use Claude Code can still adopt Claude Ship, since it is not a requirement.